**Q: I still have the token from when we applied to be an Enterprise Frontier Safeguards platform on Amazon Bedrock. Can I use it to link a customer's project to their user profile?**

That token won't do. Linking requires a new application token issued for the specific Bedrock project. Request it with the AWS CLI:

```bash
aws bedrock start-trusted-access-program-project-application \
  --program-identifier anthropic-efs \
  --project-identifier "$PROJECT_ID" \
  --region us-east-1
```

`PROJECT_ID` is the ID of the project you created for that end customer, and the program identifier is `anthropic-efs`. Store the `applicationToken` from the response in the `APPLICATION_TOKEN` environment variable. It lasts about an hour, so request it shortly before you send the call that links the project to the customer's Enterprise Frontier Safeguards (EFS) user profile.